**Questions and answers: PDFs and named tools in Adobe for Claude**

*What is Adobe for Claude?*
It is an Adobe plugin in the Claude marketplace. Acrobat and InDesign are among the products whose capabilities it brings into a Claude conversation, together with Photoshop, Lightroom, Illustrator, Firefly, Premiere, Adobe Express, and Stock.

*Can it produce a PDF, or only change an existing one?*
Both are covered by the capability called "Create, review, and refine PDFs". A design can be turned into a shareable PDF, and a PDF's pages can be organized and its content edited.

*What else can be done to a PDF?*
Adobe for Claude redacts sensitive information and adds annotations.

*Where are documents reviewed?*
They are reviewed in an interactive viewer.

*Which listed tools mention Acrobat or PDF in their names?*
Three of the tool names in the marketplace listing do: `acrobat_proxy`, `acrobat_readonly_proxy`, and `convert_pdf_to_indd`.

*Are there tools with boards in their names?*
Yes. The listing includes `boards_create_new_board`, `boards_add_items_to_board`, and `create_firefly_board`.

*Which other tools appear outside the asset group?*
Apart from the tools whose names start with `asset_`, and those named in the two previous answers, the listing includes `adobe_mandatory_init`, `animate_design`, and `change_background_color`.